Ranking listings on a ratio, working out a segment's weekly share, and measuring how closely two metrics track each other all require arithmetic across entire series or a large number of listings. For the back-office merchant agent in Anthropic's anthropics/commerce-agents repository, the `performance-insights` skill routes such questions to `run_analysis` whenever that tool is present. The agent then reports what `run_analysis` found by quoting it, without redoing the calculation itself.